**How to configure `ZoomMtg.init()` in Zoom Meeting SDK Client View**

Client View is the full-page mode of the Zoom Meeting SDK for Web, and `ZoomMtg.init()` is where its interface and features are set. These steps follow the zoom-meeting-sdk-web skill of the partner-built Zoom plugin in Anthropic's knowledge-work-plugins repository.

1. Set `leaveUrl`. It is the required option and names the URL to redirect to once the user leaves. Add `success` and `error` functions to learn how initialization went.
2. Trim the interface. `showMeetingHeader` displays the meeting number and topic and is true unless changed. `disableInvite`, `disableRecord` and `disableJoinAudio` hide the invite button, the record button and the join audio option, and `disablePreview` skips the A/V preview; these four start as false.
3. Pick a layout with `defaultView`: `'gallery'`, `'speaker'` or `'multiSpeaker'`.
4. Decide on video quality. HD needs SharedArrayBuffer. `enableHD` turns on 720p and defaults to true from version 2.8.0 onward, while `enableFullHD` turns on 1080p for webinars and defaults to false. `disableCORP` exists for development without COOP/COEP headers.
5. Switch off unwanted features. Chat (`isSupportChat`), closed captions (`isSupportCC`), breakout rooms (`isSupportBreakout`), polling (`isSupportPolling`) and webinar Q&A (`isSupportQA`) are all on by default, so they only need to be listed when being disabled.

A meeting that opens in gallery view, with no invite button and no polling, is configured like this:

```javascript
ZoomMtg.init({
  leaveUrl: 'https://yoursite.com/meeting-ended',
  disableInvite: true,
  defaultView: 'gallery',
  isSupportPolling: false,
  disableCORP: !window.crossOriginIsolated,
  success: () => console.log('Initialized'),
  error: (err) => console.error('Init error:', err)
});
```